**Saw `region="eu"` in some Claude sample code for Google Cloud. That's not a real region name, is it a typo?**

It's valid. On Claude Models on Google Cloud (Google managed), `"eu"` and `"us"` are the two multi-region values. Passing `"eu"` lets requests go to any region in the European Union through the host `aiplatform.eu.rep.googleapis.com`. Passing `"us"` does the same for regions in the United States through `aiplatform.us.rep.googleapis.com`.

A multi-region endpoint is meant for data residency within a broad geography, and it gives higher availability than pinning to one region such as `"europe-west1"`. On Claude 4.5 and later models, it costs 10 percent more than the global endpoint.